Registering a wallet in Tres Finance and fetching that wallet's on-chain data are separate steps. The fetching happens when the platform's data-collection pipeline is run for each wallet that the org has already onboarded, which brings the on-chain data into Tres. This step goes by the name Commit. Claude Code users with the TRES Finance plugin start it through the tres-data-collection-commit skill.